With Agent Battle setup finished, a participant needs to know where to watch, what to change and how to call for help. Configuration happens in `my_agent.py`, inside the block that starts `AGENT = dict(...)`. Problems are handled by typing `/cwc-fix`. To see what the Minecraft bot sees, the participant opens its camera view in a browser at `http://localhost:8088/view`. Claude passes on these pointers as part of the success step of the `/cwc-setup` command in the anthropics/cwc-workshops repository.